Enterprise Frontier Safeguards (EFS), a beta program for Claude customers, can't be combined with some of Anthropic's access programs. For that reason, a company applying for EFS should tell its Anthropic account team or Anthropic support which programs its organizations use. One combination is confirmed as allowed: EFS works together with the Cyber Verification Program.